# Worked example: one settings file with `Cd` and `Agent` rules in Claude Code

A developer keeps each project in its own folder directly under `~/code`. She wants the `/cd` command, which moves her Claude Code session, to land only on those project folders, and she wants Claude not to start the Explore subagent.

```json
{
  "permissions": {
    "allow": ["Cd(~/code/*)"],
    "deny": ["Agent(Explore)"]
  }
}
```

Before this file existed she had no `Cd` rules, and `/cd` simply prompted her to trust unfamiliar directories. The presence of a `Cd` allow rule changes it to allowlist mode, where a resolved target without a matching allow rule is refused.

| Target | Outcome | Reason |
| :- | :- | :- |
| `~/code/app` | Accepted | `*` equals one segment |
| `~/code/app/src` | Refused | Two segments follow `~/code` |
| `~/code` | Refused | No segment follows `~/code` |

The refusals come from whole-path matching. `Cd` borrows the `//`, `~/`, and `/` anchors from Read and Edit rules without their gitignore-style behavior. Should she later want nested folders, `Cd(~/code/**)` crosses segments and, because of the trailing `/**`, includes `~/code` itself, while still excluding anything outside it. The same logic applies to `Cd(**/node_modules)`: it matches `node_modules` directories however deep they sit under the current directory, but `node_modules/pkg` falls outside it.

For the subagent, the `deny` array is one of two options. She could instead pass `Agent(Explore)` through the `--disallowedTools` CLI flag.